Picture one job rolling a Claude Enterprise plugin back to an earlier version at the moment a second job uploads a new one. The served-version change is still in progress, so the Plugins API turns the upload away; a competing upload to that plugin has the same effect. Waiting briefly and resending is the right handling. The create-version response that identifies this conflict is a `409` that carries no `error_code`.